# Claude Platform chronicle: November 23 to December 4, 2026

In under two weeks, Claude Platform changed the status of several models, added a place to run agents, and opened a new security control.

The period began on November 23, 2026, when Anthropic announced the deprecation of Claude Opus 4.5. Its retirement on the Claude API was scheduled for January 22, 2027, and Claude Opus 5.5 was the recommended destination. Seven days later, on November 30, Claude Sonnet 4.5 was retired on the Claude API, with Claude Sonnet 5.5 as the suggested upgrade. Teams on other platforms were directed to Model deprecations for their own dates.

November 30 also ended fast mode (`speed: "fast"`) for Claude Opus 4.8. The effect reached past applications that called the model directly. Where fast mode requests could fall back to Claude Opus 4.8, developers were told to check that model's fallback entry, and Fallback with fast mode explained which `speed` setting to use for server-side fallback and for the SDK middleware.

On December 1, Claude Managed Agents launched in beta on Amazon Bedrock. AWS operates the service and bills for usage, and AWS IAM controls access. The Terraform provider for Claude Platform followed in beta on December 3. On the Bedrock service it could manage agents, memory stores, and memories, and many of its resources could also be managed on Claude Platform on AWS and on Claude Models on Google Cloud (Anthropic managed).

The last change came on December 4, when file checks for Inference hooks entered beta for Claude Enterprise organizations. With them, an organization's AI security server could allow or deny some files that members upload on claude.ai before those files are stored.